An analyst at a logistics firm compares several model settings and finds their costs strangely close together. Her harness multiplies total tokens by one assumed price, and it adds in the expense of the second model that scores each answer.

Both habits are flagged in the audit checklist of the eval-audit-and-sweep skill from Anthropic's cwc-workshops repository. Cost per trial should come from the recorded token counts multiplied by the per-token prices that apply, including any separate rates for cached input, reasoning/thinking tokens or tool use. A flat assumed rate does not capture those. When the grader is itself an LLM, the checklist says to log its cost apart from the cost of the system under test. Folding it in dampens the relative differences between sweep arms, the configurations being compared.